**Do the tools in Claude's computer toolset each get their own settings object, or is there one shared by all of them?**

Individual tools have their own. The Claude API's beta Messages reference defines a separate config override object per computer tool, named after the tool it adjusts. Four examples:

- `BetaComputerTripleClickConfig` holds the overrides for `triple_click`.
- `BetaComputerTypeConfig` holds the overrides for `type`.
- `BetaComputerWaitConfig` holds the overrides for `wait`.
- `BetaComputerZoomConfig` holds the overrides for `zoom`.

These differ from the input types, such as `BetaComputerWaitInput`, which describe the `input` of a single tool call. The `Config` objects carry a tool's config overrides.